What is a "relay", and why does it keep dropping? A new hire at a ski resort wonders this after spotting `relay disconnected, reconnecting` in the logs of the service that connects Claude to lift-status data.

In the tunnel client log of an MCP tunnel in Claude Enterprise, `relay` means Anthropic's tunnel endpoints. The line is expected: Anthropic can close a connection at any time, such as during its own deployments. The client reconnects by itself, and new requests use another open connection.

He should investigate if the `attempt` value keeps rising, if all connections stay down for more than 1 minute, or if a pod stops being Ready. Then he runs the `doctor` command and fixes the check that fails. On Helm, with the install name `mcp-tunnel`, `<pod>` is a pod that isn't Ready:

```bash
kubectl -n mcp-tunnel exec <pod> -c tunnel-client -- \
  /tunnel-client doctor --config /etc/tunnel-client/config/tunnel-client-config.yaml
```